A developer at a furniture retailer maintains an internal catalog of the tools his team uses, with one row per feature and columns for status, platform and data handling. He is adding the service behind a new product-description agent and can't tell whether each of its parts needs a separate entry in the HIPAA column.

One entry is enough. Claude Managed Agents, in beta on the Claude API and Claude Platform on AWS, is not eligible for HIPAA, and that status applies to all Managed Agents sub-features. It covers the endpoints `/v1/agents`, `/v1/sessions` and `/v1/environments`. An agent configured visually in the Claude Console agent builder is still a Managed Agent, so building it there doesn't alter the answer. He writes "Not eligible" once for Managed Agents and notes that it holds for every sub-feature.